**Q: I find YAML easier on the eyes than JSON. Can the `ant` CLI print Claude API responses that way without a converter?**

Yes, pass `--format yaml`:

```bash
ant models retrieve --model-id claude-opus-5-6 --format yaml
```

```yaml
type: model
id: claude-opus-5-6
...
```

When the command returns a list or a stream, its items or events come out together as one YAML list that a YAML parser can read.

One flag combination changes that shape. If you select strings with `--transform` (a GJSON path) and add `--raw-output`, those strings print as plain lines in place of the YAML list:

```bash
ant models list --transform id --format yaml --raw-output
```